Priya, a biologist who analyzes lab data in Jupyter notebooks, has enrolled in the Claude Academy course "Building with the Claude API." She opens a blank notebook and wonders what her Python environment needs before she can send Claude a single question.

The course needs two packages, and one notebook cell installs both:

```bash
%pip install "anthropic<1" python-dotenv
```

The first package, `anthropic`, is the Anthropic Python SDK, which makes the API calls. Writing it as `"anthropic<1"` pins it below version 1. The second, `python-dotenv`, loads environment variables from a `.env` file, where her API key will be stored.

Priya should leave the pin in place for the whole course. Newer package versions reject settings that later lessons teach, such as temperature and prefilled assistant messages.